**Is Prosper Global planning to keep AI for its own staff, or does it want partners using it too?**

It wants partners using it too. Prosper Global is a humanitarian organization with more than 200 programs in 35+ countries, and it has run a 13-team pilot of Claude. Anthropic asked Nayid Orozco, its AI Solutions and Delivery Manager, where the deployment goes next. Orozco answered that Prosper Global works with a wide range of partners, most of them local, and that it sees "real opportunity in helping them access and use AI too, not only using it ourselves." The answer presents partner access as an opportunity the organization sees ahead.